**Turning a PDF form into page images for inspection**

To identify the fields on a form, an Agent Skill can convert the PDF to images and have Claude examine every page image, where field locations and types are visible. An example conversion command is `python scripts/pdf_to_images.py form.pdf`, and writing that script is the Skill author's job. The approach extends to any input that can be rendered as an image. It relies on Claude's vision capabilities and is known as visual analysis.